Access that Anthropic holds on a customer-owned storage bucket in Enterprise Frontier Safeguards (EFS, in beta) outlasts the writing of new data. Anthropic uses it afterward for two jobs: reading what's already stored and deleting what has expired. On Google Cloud, turning off the bucket's encryption key leaves this access in place, since Anthropic's accounts remain able to list and delete objects. Talk to your Anthropic account team, wait until they confirm that Anthropic has stopped using the bucket, and only then remove Anthropic's grants.